A school-bus routing startup wraps its deployments in a small script that looks up a digest and pastes it into a command. The developer is adding the Claude Enterprise MCP tunnel stack to it and wants install and check in one step.

This Helm command (Helm 3.19 or later) does both:

```bash
helm install mcp-tunnel \
  oci://us-docker.pkg.dev/anthropic-public-registry/charts/tunnel:<chart-version>@<chart-digest> \
  -n mcp-tunnel \
  -f values.yaml &&
  kubectl -n mcp-tunnel rollout status deployment/mcp-tunnel
```

Two rules apply. The release name has to contain `mcp-tunnel`. The script also has to stop if the digest lookup returns an empty value, because Helm would go on to install whichever chart the registry serves instead of the verified one. The version and digest to supply are the ones already verified.